Every Friday, Dele compiles an internal digest of vendor updates and routes each item to the right team at his company. One item from Anthropic concerns using Claude inside Apple apps, and he has to decide who should read it and how to describe its status.

The labels on the entry give him the answer. The claude.com changelog entry "Call Claude from Apple's Foundation Models framework," dated June 9, 2026, is labeled Beta. It lists the department as Engineering and the account type as API.

Dele files it for the engineering team, notes that the listed account type is API, and marks it as a beta. His one-line summary says that a new Swift package lets developers call Claude through the same `LanguageModelSession` API that they use for Apple's on-device model.